Someone who has a new person's details on a business card, in an email or in notes may want them entered in GoHighLevel. MakeBox AI's Contact Manager for GoHighLevel plugin for Claude has a skill for this, which first looks for people who are already there and then adds one contact or a small pasted list. The skill's name is `add-contacts`.